"Map your builder brief to the 4Ds" is an exercise in Claude Academy's AI Fluency for Builders course. In Part I, learners read through their builder brief, a document created in the previous lesson, and tag each goal, concern, or task with the 4D Framework competency it most relates to: Delegation, Description, Discernment, or Diligence. The competency that shows up most is where their attention is already focused, and usually where they will see the fastest gains.